**Can I message the agent while a tool call is still open? And will its reply always come before the tool result?**

You can, but the order isn't guaranteed. In a Claude Managed Agents session (beta, header `managed-agents-2026-04-01`) with async tools, which let the agent work while calls run, one possible sequence looks like this, with status events left out:

```text
agent.custom_tool_use      E1, deploy
user.message               "While that runs, draft the release note."
agent.message              the draft
user.custom_tool_result    E1
agent.message              the outcome of the deploy
```

Your client sends both `user` events, and `E1` identifies the call's event. Here the agent delivered the draft before the deploy result arrived. Different orderings are equally valid, so avoid logic that assumes the reply precedes the result.